# Decision guide: read scopes for a Zoom Phone inventory

An app that only looks things up in Zoom Phone works with scopes whose action is `read`. The Zoom plugin for Claude (`partner-built/zoom-plugin` in anthropics/knowledge-work-plugins) keeps a granular scopes reference that names the OAuth scope for each endpoint. Start from what the app needs to see. Each scope below is listed with `:admin` and with `:master`.

**If it needs the list of ported numbers,** choose `phone:read:list_ported_numbers`. If it also needs details on ported numbers, add `phone:read:ported_number`, which belongs to the separate endpoint "Get ported numbers details".

**If it needs SIP groups,** choose `phone:read:list_sip_groups`. For the endpoint "List BYOC SIP trunks", the scope is `phone:read:list_sip_trunks`. These two endpoints and the two ported number endpoints fall under the Settings group.

**If it needs shared line appearances,** choose `phone:read:list_shared_line_appearances:admin` or `phone:read:list_shared_line_appearances:master`. "List shared line appearances" is the single endpoint in the Shared Line Appearance group.

**If it needs opt statuses of phone numbers assigned to SMS consent,** choose `phone:read:sms_consent_number_opt_status:admin` or `phone:read:sms_consent_number_opt_status:master`. Although the endpoint title begins with "List", this scope has no `list_` prefix in its resource name.

An inventory tool covering all of these at the `:master` level would carry six scopes:

```
phone:read:list_ported_numbers:master
phone:read:ported_number:master
phone:read:list_sip_groups:master
phone:read:list_sip_trunks:master
phone:read:list_shared_line_appearances:master
phone:read:sms_consent_number_opt_status:master
```